# Writing a rollback plan for a Claude Fable 5.2 deployment

A team that moves Messages API traffic from Claude Fable 5.1 to Claude Fable 5.2 usually wants a way back. The two models share an API surface, always-on adaptive thinking, the restriction on forced tool choice and the data retention requirement, so the upgrade is mostly drop-in. The return trip differs from the upgrade in ways the plan should record.

**Price.** Claude Fable 5.2 costs $8 USD per million input tokens and $40 USD per million output tokens, against $10 USD and $50 USD on Claude Fable 5.1. At those rates, 10 million input tokens and 2 million output tokens cost $160 on the newer model and $200 after a rollback.

**Reasoning in live conversations.** Thinking blocks carry the model's earlier reasoning. Claude Fable 5.2 reads those of Claude Fable 5.1, but Claude Fable 5.1 can't read those of Claude Fable 5.2. On rollback the API removes the unreadable blocks, the request succeeds, and the removed input tokens aren't billed.

**The first turn afterward.** Claude Fable 5.1 continues without that reasoning, which can make the first turn after the switch slower and more expensive. The same applies when a router, a client-side retry or a classifier refusal fallback does the switching.

**Visibility.** No error marks the loss. Send the `thinking-binding-controls-2026-08-01` beta header, and `input_transformations` lists each dropped block with `reason: "model_binding_mismatch"`.

**The forward direction.** A conversation begun on Claude Fable 5.1 or Claude Opus 5.5 can continue on Claude Fable 5.2. If its `system`, `tools` or earlier messages were changed along the way, it can receive the 400 "bound to a different conversation" error, so the plan should treat that error as a possible trigger to investigate.